**An uninstall error that names `installed_plugins.json`**

*Q: I've seen `"<plugin>" was not uninstalled:` before and fixed it by editing `enabledPlugins`. This time the text after the colon begins with `installed_plugins.json`. Same fix?*

No, this form has another cause. In Claude Code, a plugin uninstall that stops with `"<plugin>" was not uninstalled:` comes in two variants, and the text right after the colon tells you which one you have.

If that text names a settings file, the plugin is still switched on in `enabledPlugins` there, or the file couldn't be read or checked. If it starts with `installed_plugins.json`, that file holds content your version of Claude Code can't read. The error to look up in that case is "`installed_plugins.json` holds a record this version can't read".